A network engineer reviews a colleague's Claude browsing experiment and asks whether the list of approved sites keeps the browser from contacting any other server. In the Browser Toolset Quickstart in anthropics/claude-quickstarts, it does not. The example driver performs no request interception, which means it does not inspect the requests the browser makes on its own. The URL policy, which in the example admits the hosts in `ALLOWED_DOMAINS`, judges only the address the model asks for.

As a result, a redirect can still reach a host that the policy would refuse, and so can an image or a script on an allowed page. The quickstart's README says to block those with egress rules, meaning limits on outbound traffic, so he enforces them in the sandbox where the browser runs.